**We deliver Claude Code configuration through server-managed settings. Does a marketplace `headersHelper` in there need each developer's sign-off?**

That depends on whether Claude Code shows its approval dialog in the session. A `headersHelper` on a marketplace `url` source is the command whose JSON output is sent as HTTP headers. When server-managed settings declare it, there are two cases:

- In an interactive session where Claude Code asks for approval, the command runs only after the user approves the delivered settings.
- In one where Claude Code skips the dialog, the command runs without asking.

What the user approves is the delivered settings, not each install or update. A managed settings file on the machine is treated differently from server-managed settings: a command declared there runs without asking, including during a background marketplace refresh.